# Cloud provider APIs through Claude Tag custom connectors

In Claude Tag, an admin reaches an HTTP API that isn't in the **Add a connector** list by creating a custom connector and choosing a credential type. Three of the types are specific to cloud providers.

For Amazon Web Services, the **AWS SigV4** type serves AWS service APIs that require Signature Version 4 signing. It is meant for endpoints on `amazonaws.com`, such as `s3.us-east-1.amazonaws.com`.

Google Cloud has two types, both built on a service account key. **GCP access token (with Service Account Key)** is for Google Cloud APIs, and the proxy trades the key for an access token. **GCP IAP (with Service Account Key)** is for Google Cloud services that sit behind Identity-Aware Proxy. An admin using the access token type should know that signed URLs and downloads of large Go modules can fail if the connector covers Cloud Storage.

Whichever type is chosen, the **Allowed websites** field determines where the credential travels: it is sent only to the hosts listed there. The leftmost label of a host may be a wildcard. An entry of `*` by itself is not accepted, because a credential is always tied to specific hosts.

The host list isn't the only control. Once the connector is saved, a credential with an allow rule can be tightened further by HTTP method and path. The admin opens the connector's page, selects **Edit** in the credential's row menu, and makes the change in the **Edit connection** dialog.